# Runbook: swapping the model behind a Claude web search feature

Use these steps when a Messages API service that already has the web search tool is pointed at a different Claude model.

**Step 1. Ask the Models API.** Read `capabilities.server_tools.web_search.supported` for the candidate model. The value tells you whether it accepts web search, and no Messages request has to be sent to find out.

**Step 2. Compare with the supported IDs.** Among the Opus, Sonnet and Haiku families, web search works on:

- Haiku: `claude-haiku-5-5`, `claude-haiku-4-5-20251001`
- Sonnet: `claude-sonnet-5-6`, `claude-sonnet-5-5`, `claude-sonnet-5`, `claude-sonnet-4-6`
- Opus: `claude-opus-5-6`, `claude-opus-5-5`, `claude-opus-5`, `claude-opus-4-8`, `claude-opus-4-7`, `claude-opus-4-6`, `claude-opus-4-5-20251101`

**Step 3. Look at the tool version in use.** On `web_search_20260209` and later, `allowed_callers` defaults to `["code_execution_20260120"]`. Searches then run from inside code execution so that Claude can filter the results with code, a feature called dynamic filtering that is offered on Claude 4.6 and later models and Claude Mythos Preview. The API supplies that code execution automatically at no charge beyond standard token costs, so do not add a code execution tool as part of the swap.

**Step 4. Handle a 400 response.** A model that lacks programmatic tool calling cannot use the default caller. The API rejects the request with a 400 error whose message tells you to set `allowed_callers`. Correct the Python tool entry as follows:

```python
tools=[{
    "type": "web_search_20260209",
    "name": "web_search",
    "allowed_callers": ["direct"],
}]
```

Claude now calls web search directly, and dynamic filtering is off for that request.